**/pinecone:quickstart**

`/pinecone:quickstart` is a slash command, a command typed with a leading slash, in the Pinecone plugin for Claude Code. The plugin integrates the Pinecone vector database into Claude Code. Running this command generates AGENTS.md files, initializes Python projects and walks the user through a Python tutorial.

```
/pinecone:quickstart
```